`--field-selector metadata.name=mcp-tunnel-setup` targets a failed setup Job and its objects when they remain after you delete a Claude Enterprise MCP tunnel's Secrets on Kubernetes:

```bash
kubectl delete job,sa,role,rolebinding,netpol -n mcp-tunnel \
  --field-selector metadata.name=mcp-tunnel-setup
```

Run it if the failed Job or its pods still show up. With Argo CD, an object that stays needs its `argocd.argoproj.io/hook-finalizer` finalizer removed, for example with `kubectl edit`.